Once every few weeks, a beekeeping logbook written in Python falls over while Claude is filling in a hive inspection, and the traceback points at the line that loops over events. The developer had protected the final read of the reply and nothing else.

The logbook runs a manual loop on the Claude API with `eager_input_streaming` set on its tools, meaning tool input streams as it is generated and the server does not validate it. When the Python SDK cannot parse that JSON at all, the `ValueError` comes from the stream iterator. A guard around `get_final_message()` alone misses it, so the `try` must enclose the iteration:

```python
try:
    with client.messages.stream(
        model="claude-opus-5-6",
        max_tokens=64000,
        tools=tools,
        messages=messages,
    ) as stream:
        for event in stream:
            if event.type == "input_json":
                print(event.partial_json, end="", flush=True)
        response = stream.get_final_message()
except ValueError:
    json_retries += 1  # re-issue the turn, with a cap
```

Truncated or malformed input may raise nothing and needs separate checks.